**One product, two kinds of workload**

Suppose a product on Claude Sonnet 5 handles everyday requests and also runs an agent on very difficult coding problems. The everyday requests are well served by the default balance of tokens and intelligence, the `high` level. The difficult agent work is the case for raising the level to `xhigh`. Should speed or cost matter more than capability, a lower level makes that trade. The Claude API control behind all of these choices is the effort parameter.